**Our agents rely on memory stores and a few scheduled deployments. What belongs on the migration checklist for self-hosted Claude Managed Agents?**

Both features need a line. Memory stores are synced by your workers on a self-hosted server, so prepare the workers as you would for memory stores in self-hosted sandboxes. Your server also starts empty and can't import resources from the hosted service, so you'll create the memory stores again and update their IDs in your client.

Scheduled deployments come with extra limits. Check what a scheduled deployment can use on your server, and check when runs are late or skipped, since both can happen.